# Questions about blocked and unusual rows in Claude Code's agent view

Agent view is the research-preview screen, opened with `claude agents`, where background Claude Code sessions appear as rows.

**Why does my row begin with `Needs input ·` when a colleague's does not?**
Your list is grouped by directory, where each summary opens with the session's state as a colored word. Under the default state grouping the header supplies the state and the row shows the summary alone.

**The sentence is cut off at the terminal edge. How do I read the rest?**
Press `Space` for the peek panel. It opens with the clipped sentence: the exact question if the session is waiting, the result if it finished, the full status if it is working. Linked pull requests follow, and `↑` and `↓` step through adjacent sessions.

**I replied "yes" to a permission prompt and the session is still blocked.**
Peek replies cannot answer permission prompts or other dialogs, such as a sandbox prompt or an MCP server's request for input. Attach with `→` while the reply input is empty, and answer there.

**What is `hook output invalid:`?**
A `PermissionRequest` or `PreToolUse` hook returned output that Claude Code couldn't validate for the call in question. The row shows the hook event, that phrase and the validation error ahead of the pending request's text. A hook that fails some other way produces a row saying the hook failed. In both cases the same request is still pending.

**Why does the panel say `safe mode · customizations are off`?**
You started the session from your shell with `claude --bg --safe-mode`. Leaving it is fine. To restore customizations in the same conversation, run `claude stop <id>` and then `claude --resume`, both in your shell.